Launch day for an auction house's prompt-approval service stalls on an unexpected step. The code is deployed and tested, but the developer who wrote it has an ordinary member account in claude.ai and cannot set up the connection.

The connection she needs is Inference hooks, which send governed prompts to an organization's AI security server (her HTTPS service) for an allow or deny verdict before Claude acts. Two conditions apply. First, the feature is available only to Claude Enterprise organizations, so she should confirm that the auction house is one. Second, configuring it requires the `organization:manage` permission in claude.ai, and just two roles hold that permission: Owner and Primary owner.

Her next step is to find a colleague with one of those two roles and have that person carry out the configuration.